**Aiera plugin: event tools**

Aiera's plugin in the Claude marketplace lists five tools with events in their names, in two groups. The general event tools are:

```
find_events
get_event
get_upcoming_events
```

Third Bridge events have a separate pair:

```
find_third_bridge_events
get_third_bridge_event
```

Both groups include a `find_` tool with a plural name and a `get_` tool with a singular name. Only the general group has a tool named for upcoming events.